**Can an app charge customers from Claude Agent SDK cost figures?**

An application built on the Claude Agent SDK should not invoice its users, or take automated financial actions, based on the dollar amounts the SDK reports. Those amounts are worked out on the client and may not match the real bill, so they cannot stand in for authoritative billing data. They remain useful for understanding spend during development and for keeping an approximate budget. This warning covers the `total_cost_usd` field and the `costUSD` field.